**Connectors in Claude only return text, right? I'd love to see my task board in the chat, but I assume that can't happen.**

It can, with the right connector. Some Claude connectors are interactive, meaning they can render live interfaces directly within your conversation. Dashboards, task boards, and design tools are examples of what they can display.

Only some connectors have this capability, so check before you count on it. Open the Connectors Directory, which lists the available connectors, and look for the Interactive badge. A connector that carries the badge can show a live interface in the chat, so see whether your task tool's connector has it.